**My understanding was that Claude only takes system text at the top level, so our router merges any `role: "system"` message into `system`. Same words, different place. Why would that matter?**

That understanding is out of date. On the platforms that support mid-conversation system messages, every Claude model with preserved thinking accepts a message like this inside `messages`:

```json
{
  "role": "system",
  "content": "Plan mode is off. You can edit files."
}
```

Callers put instructions there so that the top-level system prompt stays identical on every request. When your router merges the message into `system`, it changes that prompt, and the thinking already in the conversation becomes invalid. The request then fails the prefix check and can get a 400 error. Forward each such message in the position where the caller placed it.